**Security review question: can the model or the shell worker ever end up seeing the agent identity token on a self-hosted Claude Managed Agents server?**

Not from the server directly. Whether the MCP entry uses `auth` or `agent_token_header`, the server withholds the token from the model and from the worker that runs the agent's shell and file tools. When an MCP server repeats the token in an answer, it becomes `[agent token removed]`.

That replacement catches only a simple echo, such as the token quoted in a tool's error message. An MCP server can still put it in a tool result split into pieces or encoded differently, and then the model reads it, as can anyone with access to the session's events, including the worker. Vault secrets get no such removal from tool results, even when echoed verbatim.